Content endpoints in the Claude Compliance API, which serves Claude Enterprise organizations, download the items that a chat message lists. The array that listed an item decides which content endpoint to call and which identifier to send:

| Array on the message | Identifier to pass |
|---|---|
| `files` | `id` |
| `generated_files` | `id` |
| `artifacts` | `version_id` |

An artifact entry has both an `id` and a `version_id`, and the download takes the `version_id`. These calls need a Compliance Access Key with the `read:compliance_user_data` scope.